After a driver finishes an action in the browser or on the desktop, its return value still has to become a response to Claude's call. With Anthropic's browser and computer toolsets (beta, Python and TypeScript SDKs), the driver only needs to return its output. The SDK takes that output, for that specific call, and constructs the `tool_result` from it. The driver here means the component you supply to operate the browser or desktop.